**What should `output_config` look like in the Python SDK once my agent has thrown out earlier messages? Model is `claude-opus-5-6`, budget is 128k.**

Add `remaining` next to `type` and `total`:

```python
tokens_spent_so_far = 45000

output_config = {
    "effort": "high",
    "task_budget": {
        "type": "tokens",
        "total": 128000,
        "remaining": 128000 - tokens_spent_so_far,
    },
}
```

With these numbers the countdown resumes from 83,000. You maintain `tokens_spent_so_far` yourself, because Claude API responses don't report the leftover budget. It should hold only the usage of messages already removed from the history. Messages you still send are counted by the server. Task budgets are in beta, so pass this config to `client.beta.messages.stream` with `betas=["task-budgets-2026-03-13"]`.